**The term "session budget" on Claude Platform**

"Session budget" names a beta feature of Claude Managed Agents: a hard ceiling on the spend of one session, denominated in US dollars and written in cents. Enforcement belongs to the platform, which prices the session's consumption at public list rates and issues no new model requests once the cap is reached. A request already in flight still completes. The Messages API has no session budgets. What it offers instead is the task budget, an advisory token amount that the model uses to regulate itself within a single agentic loop.